**Q: My MCP App shows a dashboard. When Claude re-renders it later in the same chat, I'd like just the latest one to be clickable. Is there a pattern for that?**

Yes, it's called instance supersession. It keeps only the newest copy of an MCP App widget active when Claude calls the widget's tool more than once in a conversation. Your server mints an election key, a value that ranks tool results by age, and returns it with each result. The widget copies share their keys over the browser's `BroadcastChannel` API, and the earlier instances disable themselves. The pattern suits widgets that represent a single piece of state, such as a shopping cart or your dashboard, where only the most recent instance should remain interactive.